**How to fill a model dropdown for a computer use product**

Suppose a product lets each customer pick a platform and then a Claude model to drive a desktop through the computer use tool. One fixed dropdown would be wrong, because support is set per model and per platform: a pairing is available, in beta, or not listed. Build the menu in layers. These three cover the common core and two special cases.

**Layer 1: always shown.** Six models have computer use available, outside beta, on all eight platforms (the Claude API, both Google Cloud offerings, both Microsoft Foundry offerings, both Amazon Bedrock offerings and Claude Platform on AWS). They are Claude Opus 5.5, Opus 5, Opus 4.8, Sonnet 5.5, Sonnet 5 and Haiku 5.5.

**Layer 2: always shown, labeled beta.** Claude Haiku 4.5 is also on all eight, in beta on each. Attach the header `computer-use-2025-01-24` to this entry. Do not reuse `computer-use-2025-11-24`, which is the header for the other beta models: Claude Opus 4.7, Opus 4.6, Opus 4.5 and Sonnet 4.6.

**Layer 3: filtered by platform.** The Claude Mythos models show why filtering is needed:

| Selected platform | Mythos entries to show |
| --- | --- |
| Claude API | 5.2, 5.1, 5 |
| Google Cloud (Anthropic managed or Google managed) | 5.2, 5.1, 5 |
| Microsoft Foundry (hosted on Anthropic) | 5.2, 5.1, 5 |
| Amazon Bedrock | 5.1, 5 |
| Amazon Bedrock (bedrock-runtime) | 5.2, 5.1 |
| Claude Platform on AWS | none |
| Microsoft Foundry (hosted on Azure) | none |

Every other model outside the first two layers needs the same per-platform check before it enters the menu.